A reevaluation in TRES Finance, as the tres-cost-basis skill of the TRES Finance plugin for Claude Code defines it, adjusts the fair market value (FMV) of inventory lots at a specific point in time. An impairment is a special case of reevaluation in which the FMV drops below cost. The skill covers listing, creating, updating and deleting reevaluations.